**Working out who sent a flagged message**

During a Safety Case investigation, two records help answer who was behind a message. Your organization's logs of message IDs are the place to identify the person who wrote the prompt. Anthropic's record is the sender, never more than one per message and sometimes absent altogether. A message read in Anthropic's beta Safety Cases API exposes that sender as `actor`, with a value of `null` if nothing was recorded.